**Checking on one family's money before a phone call**

A relationship manager gets a message: the head of a client family wants to talk in an hour about how their money is doing. He needs four things quickly. What does the family own, what is it worth, how is it spread across types of investment, and how has it performed?

The Addepar MCP connector for Claude covers each of those points. With it, users can analyze a household's holdings, market value, asset allocation and performance inside Claude. Those four items match his four questions. The manager asks in plain language, for example "Show me this household's holdings and asset allocation, and how it has performed," and the answer is grounded in his firm's Addepar data.